`unset ANTHROPIC_API_KEY` is the step that lets an exported `org:admin` OAuth token take effect in Anthropic's SDKs and the `ant` CLI. Both tools read two credential variables automatically, and when both hold a value the API key wins and `ANTHROPIC_AUTH_TOKEN` is ignored. Clearing the key in that shell makes calls to the Admin API (`/v1/organizations/*`) go out with the bearer token.

```bash
unset ANTHROPIC_API_KEY
export ANTHROPIC_AUTH_TOKEN=<org:admin OAuth token>
```